A machine learning team works from laptops but keeps its code on a GPU server. The administrator put one policy file on the server, including the list of machines that staff may connect to, and Claude Desktop doesn't pick up that list.

The team is using SSH sessions, which run Claude Code on a remote machine with Claude Desktop as the interface. Two readers are involved. The session reads the managed settings file from the remote host, unless a higher-ranked source takes priority. Desktop itself reads four keys on the local machine:

- `sshConfigs`, which pre-configures SSH connections
- `sshHostAllowlist`, which restricts the hosts
- `disableSshSavedPasswords`, which stops saved passwords (v1.49585.0 or later)
- `disableDesktopLocalSessions`, which turns off on-device Code sessions (v1.37937.0 or later)

The administrator should deliver these four to the laptops instead of the server, and check how they combine if the organization uses more than one managed source.